Picture a deployed Java service receiving a Claude API response with an enum value that was added after the service was built. Had the SDK modeled that field as a regular Java `enum`, the unfamiliar value could trigger a runtime exception, since such enums are not trivially forward compatible. To avoid that, the Anthropic Java SDK makes types like `Model` and `AnthropicBeta` open classes. Any string can become an instance through `of(String)`, as in `Model.of("some-new-model")`.